The social-content-engine skill in Anthropic's small-business plugin produces emails as text only, and Canva is entirely out of scope for the email path. Its gotchas file explains why: Canva email-template autofill puts placeholder graphics, such as stock landscapes and blank rectangles, into service-grid tiles, and variation thumbnails fail to render in chat. Generating even one Canva email design is forbidden, including one offered as a visual reference or a template preview.